A bookkeeper at a game studio has just approved on-chain data collection for the studio's wallets in Tres Finance and wants to understand the reply he got. That run is a commit, started by the `triggerCommit` mutation, and the `tres-data-collection-commit` skill in the TRES Finance plugin for Claude Code describes its three returned fields. `status` is a Boolean: `true` means the commit was accepted and enqueued, and `false` means the trigger itself failed. `message` is a short human-readable string such as "Commit triggered", which Claude shows verbatim. `commitId` is a UUID for this run, shown so he can reference the job later.

```
  Status:    true
  Message:   Commit triggered
  Commit ID: c93a6d31-2f98-4eae-859f-80b010048fbd
```

A `true` status here tells him the job is queued, not that collection is finished.